Checkmarx One is a code security product from Checkmarx, listed on Claude Marketplace among the additions that Anthropic announced on November 4, 2026. It pairs rules-based analysis with AI reasoning to find vulnerabilities in code. Anthropic's description says that it helps teams prioritize the findings and fix them before the code ships.